Inference hooks for Claude Enterprise offer three controls for rolling out enforcement gradually. Shadow mode observes the AI security server's verdicts on live traffic without acting on them. A rollout percentage inspects a chosen fraction of requests. Exclusions exempt some members, but only those who are set to **Custom roles** and are also assigned a chosen role.